A chief of staff has been asked to write one sentence explaining what the company's many automation projects are ultimately for, and he is looking for how another company put it. Canto CEO Wain Kellum gave his version in Anthropic's "Voice of the CEO" customer interview. Canto sells digital asset management software and has moved toward an agentic operating model, with its own agents on Claude performing go-to-market functions, handling support tickets, committing code, and closing out manual finance work. Kellum named the goal this way: "That's the north star: an agentic operating model that gives customers an extraordinary experience and generates more than enough to fund what we build next." The statement contains two tests. One concerns what customers experience, and the other concerns whether the model produces more than enough to pay for Canto's next round of building.